**One script, several Claude endpoints, different header needs**

Consider a script that uploads a file, creates a skill and then starts a Claude Managed Agents session over raw HTTP. Only the last step calls for a beta header:

```
anthropic-beta: managed-agents-2026-04-01
```

The upload and the skill creation can go out without it, because they belong to the Files API (`/v1/files`) and the Skills API (`/v1/skills`), both of which have left beta. Within Managed Agents, memory store endpoints use `agent-memory-2026-07-22` instead, and sending both values on a memory store request returns a 400.